A webhook, as the setup guide (`managed-agents/linear/skill.md`) for the Linear × Claude Managed Agents quickstart in anthropics/claude-quickstarts defines it, is an HTTP POST that a service sends to a URL you gave it. The body is a small piece of JSON describing an event. You register the URL once, and the service calls it whenever the event fires. The guide sums the idea up as "call me when something happens": the receiver does no polling and holds no connection open.